**A secret you generate in the Claude Console and then look after**

Running a sandbox for Claude Managed Agents (beta) on your own infrastructure usually adds one secret to your care. Your worker, the program that executes tool calls on your machines, authenticates with it. It comes from the Claude Console, and keeping it stored and rotated is your task. Workers on Claude Models on Google Cloud (Anthropic managed) and Claude Platform on AWS skip it in favor of platform credentials. This secret is called the environment key.